**Legacy ZDR: the one exception for Managed Agents**

Legacy ZDR is the only arrangement under which Claude Managed Agents (beta) qualifies for zero data retention (ZDR), and it covers self-hosted Managed Agents alone. Outside that exception, Managed Agents is not eligible for ZDR, and this includes memory stores used in self-hosted sandboxes. Sessions in Managed Agents are stateful resources, and a session's transcript persists until you delete it.